Furniture makers using a woodworking assistant spend hours planning a cabinet with Claude. Late in the session they ask for changes to a cut list from two replies back, and those measurements have to survive exactly, even though the conversation has grown too long to resend whole.

Keep-tail compaction on the Claude API (beta, header `compact-2026-09-04`, supported on `claude-opus-5-6` among other models) covers this case. On-demand compaction condenses the older turns into a summary, and the most recent turns follow that summary word for word. The developer sends only the early discussion with `"compaction": { "type": "summarize" }` and places the returned block ahead of the turns holding the cut list.

The tail has a cost. Every kept turn goes back to Claude at its full length, so keeping ten turns recovers less room than keeping two.